**`ext-apps` and `ext-auth` as Stable extensions**

`ext-apps` and `ext-auth` are the Model Context Protocol (MCP) extension repositories that SEP-3392 (Extension Lifecycle, created 2026-09-25) classifies as Stable. Their specifications move to `specification/stable/`. From the point at which SEP-3392 reached Final status, any change to their published specifications waits for a core protocol revision. `ext-auth` hosts several extensions, and each of them is classified as Stable. The existing published specifications keep their content.